**Two meanings of `invalid_client`**

An IT consultant supports two clients, a bakery chain and a translation bureau, and both report the same error in Claude Desktop:

```
invalid_client
```

Both use Claude Desktop on 3P with Claude Models on Google Cloud (Anthropic managed), the Claude API operated by Anthropic and billed through Google Cloud. They authenticate differently, so the consultant checks different things.

The bakery chain uses in-app Google sign-in, where users sign in through a browser with an OAuth client (Claude Desktop 19.28495.1 or later). There, the consultant checks that the OAuth client ID is right.

The translation bureau distributes a Google credentials file to its devices. For that method, the check is that the file holds valid Google credentials. Knowing the authentication method first tells the consultant which of the two checks applies.